**Q: My notes say Sonnet is the "speed plus intelligence" option and list just one ID. Are there more Sonnet choices in the Claude Messages API?**

Your notes match `claude-sonnet-4-6`, which Anthropic describes as the best combination of speed and intelligence. The `model` parameter of `POST /v1/messages` also accepts three other Sonnet values: `claude-sonnet-5-6`, `claude-sonnet-5-5` and `claude-sonnet-5`. Each of those three is described as an efficient model for coding and agents.

```json
{
  "model": "claude-sonnet-5-6",
  "max_tokens": 1024,
  "messages": [{"role": "user", "content": "Hello, Claude"}]
}
```

For a coding assistant or agent where efficiency matters, those three fit that description.